**Is there a way to list our Compliance API keys? And would that response expose the secrets?**

The list comes with the effective organization settings. `GET /v1/compliance/organizations/{organization_id}/settings` in Anthropic's Compliance API returns an `api_keys` array holding the Compliance API keys configured for the organization hierarchy, ordered by creation time ascending, so the oldest key comes first.

Each entry has `type` "compliance_api_key" along with `id`, `name`, `created_at`, `created_by_id`, `is_active`, `scopes` and `expires_at`. The `name` is the one given to the key at creation, and `scopes` holds the permission scopes granted to it.

Key secret values are never included. You can see which keys exist and what scopes they have, but you can't recover a key's secret from this response.